**Q: With our old scanner I had to close every ticket by hand. After I merge a patch, do I need to close the Claude Security finding myself?**

You don't have to. Claude Security (beta, Enterprise plans) tracks fixes: when the code a finding points to changes, Claude re-checks that finding. It marks the finding fixed once the check confirms the fix, so a code change alone isn't enough to close it.

The manual route remains open as well. You can always mark a finding as fixed yourself in the Claude Security UI, without waiting for Claude's re-check.